**Q: I've worked on client libraries in other languages. How closely is the Rust one in anthropic-sdk-rust supposed to copy its sibling SDKs?**

It matches them on behavior and follows Rust on form. The library design rules in the repository's CLAUDE.md contributor guide list the behavior to match: helper and option names, defaults, wire values, retry rules, credential precedence and environment variables. Structure, naming style and API shape are taken from the language itself.

In practice, an option keeps the name and default it has in the other SDKs, while the way it appears in the API is shaped by Rust. If your change diverges from the other SDKs, the guide says to put the divergence in the PR description, not in a code comment.